A documentation team runs an agent on Claude Managed Agents that fixes broken links in a GitHub repository and pushes its changes. The developer's first idea is to have the agent write a GitHub token into the remote URL inside the container, so that `git push` succeeds. That would leave the token readable by any code running in the sandbox, the container where the agent works.

Attached GitHub repositories have their own mechanism. Git operations on them are routed through a git proxy on Anthropic's side. This covers `git pull`, `git push` and GitHub REST calls. After a request leaves the sandbox, the proxy injects the `authorization_token` of the `github_repository` resource.

So the developer attaches the repository as a `github_repository` resource and supplies the token as its `authorization_token`. The agent runs ordinary git commands, and the proxy adds the token on the way out.